**Which Workspace owns a Claude API key**

To learn the Workspace an API key belongs to, look for an ID of the form `wrkspc_...` in the key's record. Keys in the organization's default Workspace are no exception: they also report that Workspace's actual ID. The value is stored as `workspace_id`, next to `"type": "workspace"`, inside the `scope` field of the Claude API's `APIKey` object.